**Questions and Answers About the WorkOS Connector for Claude**

**What is WorkOS?**
According to its Claude marketplace listing, WorkOS is an enterprise-identity platform that leading AI and SaaS companies trust. The areas named in that claim are SSO (single sign-on), Directory Sync, AuthKit user management, RBAC (role-based access control), FGA (fine-grained authorization), Vault and audit logging. The WorkOS connector brings control of the platform into Claude.

**Whose credentials does Claude use when it works in WorkOS?**
The user's own. The connector authenticates with OAuth 2.0, and Claude takes on that person's WorkOS identity and permissions.

**Is a shared API key involved?**
No. The listing states that Claude acts with the user's identity, "never a shared API key."

**Can Claude act across several WorkOS environments through the connector?**
It cannot. Claude's activity is confined to a single environment.

**Does the user need to know the name of a WorkOS operation before asking for something?**
That is not necessary. The connector lets Claude discover what is available: it can list the operations that are supported, see which inputs each one takes, and select the right operation for the request.

**How do discovery and identity fit together?**
Discovery settles which operation matches the request. Whichever one Claude selects is then carried out under the requesting user's WorkOS identity and permissions, inside that one environment.